**Decision guide: REST API or MCP for Zoom meeting automation**

The Zoom plugin is a partner-built Claude plugin in Anthropic's knowledge-work-plugins GitHub repository. Its "Meeting Automation" use-case guide explains how to use the Zoom REST API to create meetings, update their settings, manage participants and delete meetings without manual intervention. The first decision is which of two skills fits the job.

*Is the main goal deterministic backend automation?* Then the guide says to stay on the REST API. The matching skill is `zoom-rest-api`, which the guide lists as primary.

*Is the main goal for an AI agent to invoke tools?* Natural-language meeting management is the guide's example of this case. Here it says to route to `zoom-mcp` instead, which it lists as an optional alternative for AI-driven tool workflows.

For the REST path, the guide names two prerequisites. The project needs either a Server-to-Server OAuth app or an OAuth app, and it needs the `meeting:write` scope.

With an access token in hand, the guide's quick start creates a meeting by sending a `POST` to `https://api.zoom.us/v2/users/me/meetings`. The request carries a bearer token in the `Authorization` header and declares a JSON content type. Its body holds `topic`, `type` set to 2, `start_time` written as a UTC timestamp, and `duration`:

```bash
curl -X POST "https://api.zoom.us/v2/users/me/meetings" \
  -H "Authorization: Bearer {accessToken}" \
  -H "Content-Type: application/json" \
  -d '{
    "topic": "Automated Meeting",
    "type": 2,
    "start_time": "2024-01-15T10:00:00Z",
    "duration": 60
  }'
```